**Q: I plan to tidy up my productivity plugin memory files by hand. I believe the file names should be lowercase with hyphens. Is that right, and are there other style rules?**

That's right. The memory-management skill in Anthropic's productivity plugin specifies lowercase filenames with hyphens, and gives `project-phoenix.md` and `todd-martinez.md` as samples.

Three other formatting conventions go with it. Terms in `CLAUDE.md`, the working-memory file, are bolded for scannability. The glossary uses tables for easy lookup. Nicknames and alternate names are always captured. A sample table from the skill's `CLAUDE.md` template shows the bolding:

```markdown
| Name | What |
|---|---|
| **Phoenix** | DB migration, Q2 launch |
```